A game-server admin agent searches logs all evening, and each search returns pages of output that nobody needs an hour later. The conversation itself is short; the bulk is stale tool output. The developer's workaround cuts the oldest turns to get rid of it.

That is costly on Claude models with preserved thinking, such as Claude Sonnet 5.6. When application code cuts older turns or replaces them with its own summary, the thinking in the kept turns becomes invalid. It must then be removed or handled with `"drop_block"`, and every new cut repeats the problem. Left unhandled, invalid thinking fails the prefix check and can produce a 400 error.

For old tool results specifically, the Claude API feature to use is context editing. Remove the home-made cut and let context editing clear the old log output.